An app on the Zoom Video SDK for Web can tell five connection situations apart. A first attempt is reported as `Connecting` and success as `Connected`. A dropped link that is being retried shows up as `Reconnecting`, a disconnection from the session as `Closed`, and a failed connection as `Fail`. Each value arrives in the `state` field, sometimes with a `reason` string, which is optional. The event that delivers them is `connection-change`.

```typescript
client.on('connection-change', (payload: {
  state: 'Connected' | 'Connecting' | 'Reconnecting' | 'Closed' | 'Fail';
  reason?: string;
}) => {});
```